Sometimes the only goal is to execute the Setup and `SessionStart` hooks configured for Claude Code, with no conversation afterward. The CLI covers that case with a flag that runs both kinds of hooks and exits once they have run. That flag is `--init-only`, and no conversation with Claude begins when it is used:

```bash
claude --init-only
```